# How Claude Cowork in the Cloud Relates to Your Computer

With Cowork in the cloud, Claude does its work on Anthropic's servers and not on the user's machine. Sessions and files are saved to the Claude account, so desktop, web, and mobile all show the same ones. Closing a laptop does not halt a task, because the laptop was never the place where the task ran. Scheduled tasks follow the same logic: they run in the cloud, with no device online and no computer kept awake.

Local files are the part that still depends on the computer. Folders remain on the user's machine, and three conditions limit how a cloud session reads and writes the files in them:

- The folder must be one that the user has connected.
- The Claude Desktop app must be open on that computer, since access passes through it.
- The permissions that the user already set continue to apply.

Quitting the desktop app therefore has a partial effect. The session carries on in the cloud, but local files are out of its reach while the app is closed.

When a task needs one of those files in the cloud, Claude fetches a copy of only that file. Deleting the session also deletes the fetched copies, in line with Anthropic's data retention practices. A separate question, whether conversations are used to improve Claude, follows the "Help improve our AI models" setting in Settings > Privacy.